A hobbyist writing a terminal chat companion in Python dislikes the silent wait before each reply appears. He has been faking a typing effect by printing the finished answer slowly.

Streaming in the Anthropic Python SDK gives him the real thing. `client.messages.stream()` opens a streamed Claude Messages API request, and its `text_stream` yields text as it arrives:

```python
client = anthropic.Anthropic()

with client.messages.stream(
    model="claude-opus-5-6",
    messages=[{"role": "user", "content": "Hello"}],
    max_tokens=256,
) as stream:
    for text in stream.text_stream:
        print(text, end="", flush=True)
```

The request goes to `claude-opus-5-6` with `max_tokens` set to 256. In the loop, `end=""` keeps the pieces from being split by added newlines, and `flush=True` pushes each piece to the terminal at once. The SDK reads the underlying server-sent events, so his script deals only with strings and the artificial delay can go.